**We removed a Slack workspace from Claude Tag and set it up again, and now the ID we saved returns 404. I thought those IDs were permanent?**

They are stable only while the workspace stays set up. In the Claude API's beta Claude Tag endpoints, a workspace's `id` starts with `slws_`, and it does not change during that time. Neither does `created_at`, the time the workspace was set up by whichever route. Removing the workspace and setting it up again produces a new `id`, and the old one keeps returning 404.

To find the new `id`, look the workspace up by its Slack identifier:

```bash
curl 'https://api.anthropic.com/v1/organizations/claude_tag/slack_workspaces?slack_workspace_id=T0123ABCD' \
    -H 'anthropic-version: 2026-10-21' \
    -H 'anthropic-beta: experimental-claude-tag-2026-10-21' \
    -H "Authorization: Bearer $ANTHROPIC_API_KEY"
```